# Test plan: assertions for a client of self-hosted Claude Managed Agents

An integration suite written against hosted Claude Managed Agents needs new expectations before it runs against a self-hosted server. The five cases below each pair a server behavior with the client behavior to verify.

**Case 1: routing.** Requests to the Messages API, or to any other API outside Managed Agents, get a `404` error from the server. Assert that such requests go through a second SDK client aimed at the Claude API or your inference provider. Dreams requests also get `404`, so assert that the client no longer makes any.

**Case 2: skills.** The server refuses an agent that names the prebuilt `docx`, `pdf`, `pptx`, or `xlsx` skill. Assert that agent definitions use custom skills, uploaded from the source at https://github.com/anthropics/skills.

**Case 3: confirmations.** Approve two tools in a row and assert that the client sends two requests, each holding a single `user.tool_confirmation` event. Combining a confirmation with another confirmation, a message, or a tool result produces a `400` error. Exclude sessions with async tools from this case, because the limit doesn't cover them.

**Case 4: retry detection.** Feed the monitor a `session.error` event whose `retry_status` has the type `retrying`, and assert that it flags a retry. Java and PHP spell the field `retryStatus`, while C# and Go use `RetryStatus`. Delete tests that expect `rescheduling`: the session's status stays `running`, and a filter on `rescheduling` comes back empty.

**Case 5: overloaded lists.** A loaded server can hold a list request for up to 60 seconds and then return a `529` error. Simulate that response and assert that the client waits for the time in the `retry-after-ms` header before retrying. If real runs hit this often, use smaller pages or fewer simultaneous requests.